**Candidates for a seed-catalog agent on bedrock-runtime**

A landscaping firm's developer has been scraping nursery websites with brittle scripts that break whenever JavaScript builds the page. The firm reaches Claude through Amazon Bedrock (bedrock-runtime), and she wants to know which models could take over the clicking and reading.

The browser use tool fits tasks that stay inside webpages, including pages built with JavaScript. She adds an entry of type `browser_toolset_20260801`, with no `name`, to `tools` in a Messages API request, and her application executes each call in its own browser. Amazon Bedrock (bedrock-runtime) lists 13 models for the tool:

- Claude Mythos 5.2 and 5.1
- Claude Fable 5.2, 5.1, and 5
- Claude Opus 5.6, 5.5, 5, and 4.8
- Claude Sonnet 5.6, 5.5, and 5
- Claude Haiku 5.5

Page content is untrusted input, and Claude's actions on live sites can have real effects.